**Why `/effort` can't go higher in a Code session**

A user in a Code session of Claude Desktop on third-party (3P) can set effort through Claude Code's own means, for example by running the `/effort` command or by defining the `CLAUDE_CODE_EFFORT_LEVEL` environment variable. Neither route gets past the per-model ceiling in the Claude Desktop configuration. If the model is capped at `medium`, those Claude Code settings are held to that limit too. The ceiling comes from the `maxEffort` field on the model's entry in `inferenceModels`, the list of models that the picker offers.